**I have the Workspace Developer role in the Claude Console. What kinds of API keys can I make?**

Your workspace role lets you create two types of Developer API key in that workspace: personal keys and legacy workspace keys. On Claude Platform, the same holds for all three roles that can create keys: Workspace Limited Developer, Workspace Developer, and Workspace Admin. A workspace is a division of your organization that separates projects, environments, or teams.

One workspace is an exception. In the Claude Code workspace, which Anthropic creates automatically when a member first signs in to Claude Code with a Console account, you can't create keys manually from the Console. Claude Code mints a per-user key there at sign-in.